Suppose a developer ran 15 Claude Code sessions in a day, made 8 commits and 2 pull requests through Claude Code, and had it add 342 lines and remove 128. The Claude API's beta Claude Code Usage Report (`GET /v1/organizations/usage_report/claude_code`) expresses that day as the object below. The two line counts sit one level deeper than the other figures, inside `lines_of_code`. The whole object is a record's `core_metrics` field.

```json
{"commits_by_claude_code": 8, "lines_of_code": {"added": 342, "removed": 128}, "num_sessions": 15, "pull_requests_by_claude_code": 2}
```